**Which `ANTHROPIC_*` variables should my AKS deployment set for federated auth in Python?**

*First time using Entra Workload Identity with Claude, and I'm filling in the pod's env block.*

Four variables feed `WorkloadIdentityCredentials`, a class imported from `anthropic` and given to the client as `credentials`:

```python
import os
from pathlib import Path

import anthropic
import requests
from anthropic import WorkloadIdentityCredentials


def fetch_entra_token_via_federation() -> str:
    federated_token = Path(os.environ["AZURE_FEDERATED_TOKEN_FILE"]).read_text()
    response = requests.post(
        f"https://login.microsoftonline.com/{os.environ['AZURE_TENANT_ID']}/oauth2/v2.0/token",
        data={
            "client_id": os.environ["AZURE_CLIENT_ID"],
            "grant_type": "client_credentials",
            "scope": "api://<APP_ID>/.default",
            "client_assertion_type": "urn:ietf:params:oauth:client-assertion-type:jwt-bearer",
            "client_assertion": federated_token,
        },
        timeout=5,
    )
    response.raise_for_status()
    return response.json()["access_token"]


client = anthropic.Anthropic(
    credentials=WorkloadIdentityCredentials(
        identity_token_provider=fetch_entra_token_via_federation,
        federation_rule_id=os.environ["ANTHROPIC_FEDERATION_RULE_ID"],
        organization_id=os.environ["ANTHROPIC_ORGANIZATION_ID"],
        service_account_id=os.environ["ANTHROPIC_SERVICE_ACCOUNT_ID"],
        workspace_id=os.environ.get("ANTHROPIC_WORKSPACE_ID"),
    ),
)
```

The rule, organization and service account IDs are read by indexing `os.environ`, while the workspace ID goes through `os.environ.get`. The fifth argument, `identity_token_provider`, takes the function that returns the Entra token. Pass the function itself, with no parentheses. `<APP_ID>` is the client ID of the app registration for the Claude API audience.